**Q: I listed my parameters as required in the tool schema, so I assumed my Kotlin MCP handler would get plain non-null values. How do I actually read them?**

They don't arrive as plain non-null values. In a Model Context Protocol (MCP) Kotlin SDK handler (the lambda passed to `server.addTool`), arguments come from `request.arguments`, and the expressions that read them are nullable. Use `jsonPrimitive?.content` for a string and `jsonPrimitive?.doubleOrNull` for a number, then check for missing values yourself:

```kotlin
val state = request.arguments?.get("state")?.jsonPrimitive?.content
val latitude = request.arguments?.get("latitude")?.jsonPrimitive?.doubleOrNull
val longitude = request.arguments?.get("longitude")?.jsonPrimitive?.doubleOrNull

if (latitude == null || longitude == null) {
    return@addTool CallToolResult(
        content = listOf(TextContent("The 'latitude' and 'longitude' parameters are required.")),
        isError = true,
    )
}
```

The Kotlin weather example server (kotlin-sdk 0.16.0) makes this null check in both of its tools, even though their parameters are listed in `required`.